The top of the file is where a cycling club's volunteer programmer gets stuck. He is writing a Rust tool that has Claude turn a season of ride reports into short recaps in one bulk job, and he tried pulling every type from a single module.

With the Anthropic Rust SDK's Message Batches API, the types come from two paths. The batch-specific ones live in `anthropic::types::messages::batches`. `StopReason`, which says why a message ended, lives one level up in `anthropic::types::messages`.

```rust
use anthropic::types::messages::StopReason;
use anthropic::types::messages::batches::{
    BatchCreateRequest, BatchCreateRequestParams, MessageBatchProcessingStatus, MessageBatchResult,
};
```

`BatchCreateRequest` and `BatchCreateRequestParams` describe what he submits. `MessageBatchProcessingStatus` is compared while polling for the end of the batch, and `MessageBatchResult` is matched on each result line. `StopReason` is then checked on the messages that succeeded.